Contributions to the Anthropic SDK for C# are licensed under the Apache License, Version 2.0, which is given in the LICENSE file of the project's repository. A contributor agrees to this licensing through the act of contributing. The condition is set out under the "License" heading of CONTRIBUTING.md, the contributor guide for anthropics/anthropic-sdk-csharp on GitHub.